Marta administers Claude Code access for a fintech company. The payments engineers have their own AWS account, and she wants their requests to go there first while everyone else uses a common account.

The Claude apps gateway handles this in `gateway.yaml`, with one named upstream (an inference destination) per team, each carrying its own role and identity provider group:

```yaml
upstreams:
  - name: bedrock-payments
    provider: bedrock
    region: us-east-1
    auth: {}
    assume_role:
      role_arn: arn:aws:iam::111111111111:role/claude-gateway-bedrock
    groups: [payments-eng]
  - name: bedrock-shared
    provider: bedrock
    region: us-east-1
    auth: {}
```

Here `assume_role` reaches the payments account, and `groups` limits that upstream to `payments-eng` developers. Further teams get entries of the same shape above `bedrock-shared`. That final upstream has no `groups` list, which leaves it open to every developer, and for that reason it goes last. Marta needs Claude Code v2.1.314 or later on every gateway replica to use `groups`.